Skills, the reusable instructions given to an agent, are often too prescriptive for Claude Fable 5 when they were developed for prior models. Carried over unchanged, they can degrade output quality. The recommended step is to refactor existing prompts and skills: review them, and consider removing older instructions wherever the default performance of Claude Fable 5 is better than its performance with those instructions in place.